**Porting a tool-using agent to Claude Opus 4.6: keep the interleaving beta?**

*Our requests carry `interleaved-thinking-2025-05-14` plus a `budget_tokens` value. If I point them at `claude-opus-4-6`, does thinking between tool calls carry over?*

No. Claude Opus 4.6 ignores the `interleaved-thinking-2025-05-14` beta, so sending it changes nothing. The model does support extended thinking with `budget_tokens`, but that beta won't make it think after tool results. To have Claude Opus 4.6 think between tool calls, move the requests to adaptive thinking:

```json
{"thinking": {"type": "adaptive"}}
```

With adaptive thinking, `output_config.effort` is the control for thinking behavior. The switch also takes you off extended thinking, which is a deprecated setting intended for earlier models where adaptive thinking isn't available.